**Our product dashboard has grown to dozens of charts and nobody looks at it anymore. How many metrics does Anthropic's metrics-review skill suggest keeping, and how do I choose?**

The metrics-review skill in Anthropic's product-management plugin says to focus on the 5-10 metrics that matter, noting that "A dashboard with 50 metrics helps no one." The remaining metrics need not be thrown away; the skill says to put everything else in a detailed report. For deciding what stays, its actionability principle gives a direct filter: each metric on the dashboard should be one the team can influence. A metric the team cannot act on does not belong on the product dashboard.